Does a tool function have to catch its own failures and build an error result for Claude? A hand-written Claude API loop needs such code around each tool call, but one setup lets the function simply raise:

```python
if attendees and len(attendees) > 10:
    raise ValueError("Too many attendees (max 10)")
```

The exception is wrapped internally, and the same machinery formats results and manages the conversation. That setup is the SDK tool runner, started in Python through the beta namespace with `client.beta.messages.tool_runner()`.